**`organizationPluginsUrl` in Claude Desktop**

`organizationPluginsUrl` is a Claude Desktop managed configuration key that was deprecated in v1.25927.0 (2026-08-04). The same release removed it from the configuration reference. Deprecation did not disable it, since the key was still honored. For configuring organization plugins, the better choice is the `allowedPluginMarketplaces` key.